**Design note: tool access for a migration-checking skill in Claude Code**

*Goal.* A Claude Code skill (instructions in a `SKILL.md` file) should inspect database migration files without permission prompts for reading and without stopping to question the user.

```yaml
---
name: check-migrations
description: Check database migration files for ordering problems
paths:
  - "db/migrations/**/*.sql"
allowed-tools: Read Grep
disallowed-tools: AskUserQuestion
---
```

*Activation.* `paths` lists glob patterns for the files that activate the skill. We chose a YAML list; a comma-separated string is also accepted. The syntax matches path-specific rules. Patterns resolve against the primary working directory, with the caveat that some cases resolve against Claude's current directory.

*Granting.* `allowed-tools` lets Claude call `Read` and `Grep` without a permission request after the skill has been invoked. The grant is temporary.

*Denying.* `disallowed-tools` works in the other direction: Claude Code refuses calls to the listed tools while the skill is active. Denying `AskUserQuestion` is also the usual choice for a background loop. Both tool fields accept a space-separated string, a comma-separated string or a YAML list.

*Known limits.* This skill has no `context: fork`, the setting that would move it into a forked subagent. The denial therefore applies to calls that Claude makes after the user or Claude invokes the skill, and it lasts for the rest of that turn. The field also shares a limit with deny rules: it cannot block the `EndConversation` tool as long as any other tool remains.

*Deferred.* A skill can carry its own hook definitions in the `hooks` field, written as a YAML map whose keys are event names such as `PreToolUse`. We left that field out of the first version.